**Letting Claude call your functions through the Messages API**

To have Claude request a call to one of your own functions, describe that function in the request you send to `POST /v1/messages`. The model may then answer with a `tool_use` content block that carries the input it generated. Your code runs the function with that input and, if you choose, reports the outcome in a `tool_result` content block. The Claude Messages API body parameter that carries these definitions is `tools`, an array that a request is free to omit.